**Keeping console-managed devices on your settings**

Configuring Claude Desktop on 3P (Claude Desktop on a third-party provider) in the web-based Enterprise Admin Console does not, on its own, hold a device to that configuration. Enforcement takes one extra step: a machine-level managed profile that restricts the organizations a user may sign in to. The key for this is `forceLoginOrgUUID`. While a migration from Claude Enterprise is in its overlap period, include the console organization along with any other organization people still use. After the last wave, the Claude Enterprise organization's ID can be removed, except for users who keep Claude Enterprise.